A junior lawyer has just run a quick review of an HR proposal to use AI on job applications. The result is short, and he wonders whether it counts as the full analysis or whether more work lies ahead.

The review came from the use-case-triage skill in Anthropic's ai-governance-legal plugin (claude-for-legal repository), which describes itself as "a gateway, not a destination." Its job has three parts: classify the proposed use case, flag what is required, and route it onward. The deep work belongs to a different skill in the same plugin, aia-generation, where AIA stands for AI impact assessment.

He should therefore read the triage output as a classification with directions. When a use case has no match in the company's registry, for example, triage defaults to CONDITIONAL pending an impact assessment and routes the proposal there.